**The map inside the panel stays empty**

Field technicians at a utility use a remote connector whose interactive panel should include a street map. The panel appears in Claude Desktop on 3P, but the map doesn't. Administrator Gwen investigates.

The panel is an MCP App widget from a remote managed server. In Claude Desktop 20.10192.0 or later, such a widget can show public websites, such as a map or a video player, under two conditions. The widget has to name the website's host in full, and `allowedEgressHosts` has to cover that host with an entry that isn't an object. While the key is unset, widgets show no websites.

Before Gwen adds the map's host, she should know that Claude's shell commands and Web Fetch can also reach it afterward. Embedded websites don't work in a HIPAA-ready organization on the Enterprise Admin Console.